`subtasks` is the single, required input of `Workflow`, the custom fan-out tool in Anthropic's orchestration mode example (Claude API, Python SDK, `claude-opus-5-6`). It is an array of strings. Each string is an independent subtask prompt that runs as its own parallel agent, and the results are collected afterward. Since one call can start many subagent conversations, token usage multiplies. The shape of the schema:

```python
{
    "type": "object",
    "properties": {"subtasks": {"type": "array", "items": {"type": "string"}}},
    "required": ["subtasks"],
}
```